The 403 Forbidden status (`permission_error`) covers only some of the access problems in the Claude API. Two common ones use other codes. A request for a model that the organization cannot use is normally answered with a 404. A request whose `anthropic-beta` header names a beta the organization is not enabled for is answered with a 400. Error handling that looks only for 403 will miss both.